Sheet music saved by a choir-library agent lands in folders whose paths contain backslashes, and some file names include double quotes. The developer wrote a helper that puts a backslash before those characters so that the path reads cleanly once quoted.

Remove the helper. The browser use tool (`browser_toolset_20260801`) takes download reports as entries in `browser_state.state_changes`, and the Claude API renders each entry as a line of text for Claude. While rendering, it wraps `url`, `path` and `error` in double quotes and escapes any double quotes and backslashes inside them. Your application must not pre-escape these three values, since the API escapes whatever it is given.

The escaping doesn't make the values safe. All three reach Claude as text, so treat them as untrusted input, and keep them free of control characters and within 4,096 characters each.